**My MCP server isn't reachable on the web. Does the elicitation identity check still apply?**

*No web front end, no session cookies. I assumed the anti-phishing stuff for URL elicitation was only for hosted servers.*

It still applies. URL mode elicitation in the Model Context Protocol (MCP) directs a user to an external URL, and an attacker can forward that URL to a victim. The 2026-07-28 specification recognizes that some servers are not accessible via the web and may be unable to identify the user with a session cookie. Such a server must use a different mechanism to establish that the person who opens the elicitation URL is the same user for whom the elicitation was generated.

No particular substitute is prescribed. As in every implementation, the mechanism **MUST** be resilient to attacks where an attacker can modify the elicitation URL.